Mariam moved from the sales team to customer support in mid-May. The sales operations lead pulls May's Claude usage for his team and sees her last active day as May 14, although he knows she used Claude yesterday.

He queried the Claude API's List User Activity endpoint (`GET /v1/organizations/analytics/users`) with `filter[]=rbac_group_id:{id}`, which scopes results to one RBAC (role-based access control) group. On any request with `filter[]`, only days matching the filter count toward `last_activity_date`. With a group filter, the field is the last day the user was active while a member of that group, consistent with the row's other metrics. Mariam's later activity happened outside the sales group, so it does not move the date; dropping the group filter would include it.

The endpoint requires a Claude Enterprise plan and a `read:analytics` API key. The field appears only when last-activity reporting is enabled for the organization.